A trivia-night app generates its question intros with Claude Sonnet 4.5, and the founder wants that text to keep the mark Anthropic puts on AI-written output. The developer has been tuning randomness settings in each request to make the intros livelier, and those two goals now pull against each other.

The mark is Anthropic's text watermark. To keep it, send requests without the sampling parameters `temperature`, `top_p`, and `top_k`. When a request sets any of them to a non-default value, the output might not carry the watermark. This guidance holds for Claude Opus 4.6, Claude Sonnet 4.6, Claude Opus 4.5, Claude Sonnet 4.5, Claude Haiku 4.5, and Claude Opus 3.

For the trivia app, the fix is to delete all three parameters from the request. The developer should also confirm that no framework or client library sets them on the app's behalf.